Prebuilt self-hosted workers are ready-made workers for Claude Managed Agents. A worker claims sessions from a self-hosted environment and runs the tool calls of those sessions. The workers ship in the `ant` CLI and in the Python, TypeScript and Go SDKs. They belong to self-hosted sandboxes, the setup in which tool calls run on your infrastructure while Claude runs on Anthropic's side.